*Needs an eval*, *proposed* and *applied and measured* are the statuses that `/claude-api cost-optimize` attaches to diffs in its Claude API cost-optimization report, and every diff in the list of proposed changes is tagged. Only one of the three means that the change was made and tested: *applied and measured*. A diff earns that tag solely where the user approved the measurement runs, so a diff with no approved runs stays a proposal.